`memory_version_id` is a read-only attribute in the `items` of the Anthropic Terraform provider's `anthropic_beta_memories` data source, which lists the memories in a memory store. It gives the ID, in the form `memver_...`, of the memory version that holds the memory's current content. Memory versions do not have a flag that marks the latest one, so their IDs should be compared with `memory_version_id` instead.